**Troubleshooting reference: profile grant messages in Anthropic Sandbox Runtime on Windows**

These entries cover the alpha Windows support of Anthropic Sandbox Runtime, where the `srt-win` binary maintains a profile grant (read access to parts of the user profile for the sandbox group) and a list of exclusions left out of it.

**`srt_win_outdated`.** The session will not start because `srt-win` does not report the capabilities that the library needs. It happens with or without a recorded grant. A program that embeds its own `srt-win` can end up with a different build from the library.

**`profile_exclusion_read_grant`.** `initialize()` found that a path the session would grant reaches a built-in or added exclusion recorded with the grant, and rejected before granting anything. Links, junctions, short names and case are resolved first, and `srt-win acl grant` repeats the check itself. It cannot occur when no grant is recorded, as nothing in the profile is readable by default then.

**A project directory is refused.** An earlier setup may have recorded a session's own `denyRead` or `credentials.files` path, such as a project's `.env`, as a persistent exclusion. Those are intended for stores: every session protects them, and none can write to a root above them. Rerun the grant with the list you want and `replaceExclusions: true`.

**`kept_grants_in_use`.** A removal of the grant (`srt-win profile forget`, `forgetWindowsProfileRead({ srtWin })`, `forgetWindowsProfileReadAsync()` or `windows-uninstall`) met a running sandbox session or command. Nothing was removed, and the error names the process. A successful removal clears the group's entry from all recorded paths, restores each access list as it was and removes empty directories the grant made. `srt-win profile status` lists what is on record.

**`deferred`.** In `srt-win profile forget --json`, this holds recorded paths on unreachable volumes that nothing recorded could locate later. The removal completed without them. They are off the record and may still carry the entry if the volume returns.